Six document-preservation notices are running at a manufacturer, and its litigation paralegal keeps losing track of when each went out and how many people received it.

The `/legal-hold --status` report, part of the litigation-legal plugin in Anthropic's claude-for-legal repository, puts those details first. Under its title, the template opens with a table headed "Active holds", one row per matter:

```markdown
| Matter | Issued | Last refresh | Next refresh | Custodians | Status |
|---|---|---|---|---|---|
| [slug] | [date] | [date] | [date] | [N] | [ok / ⚠️ refresh due / ❌ overdue] |
```

A refresh is a periodic reaffirmation of the hold. Custodians are the people who received the notice and must preserve material, and the table gives them as a count. The last column shows the paralegal whether each hold is ok, has a refresh due, or is overdue.